**Getting the conversation back out of the runner**

Tomasz knows that his paused image-analysis run must continue from where it stopped. What he lacks is the conversation itself: the tool calls and magnified crops accumulated inside the runner while it looped.

The Claude Cookbook zoom-tool recipe (November 22, 2025) shows how to read them in the Python SDK. `runner` is the object returned by the beta call `client.beta.messages.tool_runner(...)`, and `final` is the message from `runner.until_done()` whose `stop_reason` is `"pause_turn"`.

```python
snapshot = {}
runner.set_messages_params(lambda params, _out=snapshot: (_out.update(params), params)[1])
messages = [*snapshot["messages"], {"role": "assistant", "content": final.content}]
```

The lambda copies the runner's current parameters into `snapshot` and returns them unchanged, so `snapshot["messages"]` holds the transcript. The last line adds the paused assistant content at the end. Tomasz passes this `messages` list to a new `tool_runner`, which continues the turn.